**Q: Two log entries for each shell command feels wasteful. Why not a single entry with command and output together for Claude's bash tool?**

A combined entry can only be written once the output exists, and some commands never get that far. With the Claude API's bash tool (`bash_20250124`), your application runs the commands Claude requests, and one of them may hang or break the session. Recording the command before it runs means that case still leaves a record. The output is then logged in a second entry after the command completes. Put both steps in one wrapper function and route every command through it, so that nothing reaches the shell without appearing in the audit trail.